Thirty skills for AI-assisted integration work on the Celigo platform come packaged together in one Claude marketplace plugin. Someone working on Celigo can draw on them for data movement (flows, syncs, exports/imports, mappings), for connectivity (connections, APIs, B2B/EDI), for AI agents, scripts, settings forms, topics and file storage, and for integrations, templates, access control and troubleshooting. The plugin carries the platform's own name, Celigo.